At a veterinary clinic group, an agent drafts follow-up reminders and calls a tool the team wrote to fetch each pet's vaccination dates. One morning the reminders stop, and the developer assumes the agent is still grinding away on something slow.

The agent runs on Claude Managed Agents (beta, header `managed-agents-2026-04-01`) with a self-hosted sandbox, where the team's own worker claims sessions and runs tool calls. There, a custom tool call that never returns has a recognizable signature: the session sits `idle`, and its stop reason is `requires_action`. The developer should check those two values first.

When both match, the call either needs a tool confirmation or has no worker or client serving it. A memory store that fails to mount produces the same pair of values shortly after a worker claims the session, with no error event, and the worker's log records that failure.